Marek maintains a chat widget for a bike shop. His parser assumes that each reply is either a sentence for the customer or a request to look something up, never both, and it drops part of some replies.

On the Claude API, a response's `content` is a list of blocks, and a single Claude Sonnet 5.5 response with thinking and tools can mix their types. In the Claude Cookbook example, the initial response had the stop reason `tool_use` and four blocks in this order: one `thinking` block with the reasoning, one `text` block announcing the two checks, and two `tool_use` blocks requesting `weather` and `news`. Listing the types with the Anthropic Python SDK shows the shape of any turn:

```python
print(f"Stop reason: {response.stop_reason}")
for i, block in enumerate(response.content):
    print(f"Block {i + 1}: Type = {block.type}")
```

When Marek sends tool results, the whole assistant turn goes back unchanged, with all blocks in order.